# Symptom: no error appears, but the EFS bucket stays empty

**Applies to:** Enterprise Frontier Safeguards (EFS, in beta) workspaces that store Sealed Safety Data in a customer-owned Google Cloud Storage bucket.

**What you see:** The Admin API attach or the Claude Console save seemed to go through, yet no new objects have reached the bucket.

**Possible cause 1: the change is still taking effect.** An Admin API attach sets the External Storage (Anthropic's record of your bucket) to `active`, but it doesn't work instantly. Send only test requests with no sensitive data until objects arrive, then wait 10 more minutes. When another workspace already writes to the bucket, new objects prove nothing about this workspace, so ask your Anthropic account team before you send real traffic.

**Possible cause 2: you are over a limit.** Anthropic restricts how many buckets and how many workspaces you can use. Exceeding either limit stops data from reaching your bucket while the Claude Console stays silent. Plans for more than one bucket or many workspaces belong with your account team before any bucket is selected or attached.

**Possible cause 3: Legacy Zero Data Retention on Google Cloud.** For Claude Models on Google Cloud (Anthropic managed), an organization with that arrangement might have Sealed Safety Data sent to Anthropic-managed storage initially. Such an organization talks to its account team ahead of the select or attach step. In the Claude Console it uses a new workspace, and it chooses the **Enterprise Frontier Safeguards** card and its bucket while creating that workspace.